Block-level `cache_control`, a prompt caching breakpoint that you place on a message block yourself, needs cleanup when a message thread is replayed. Message threads are the beta Claude Messages API feature (header `message-threads-2026-08-12`) that holds a conversation server-side, and on a thread a breakpoint can't be moved or removed after it is sent. A replay sends your full copy of the conversation in a new create request. Before sending it, strip the breakpoints from the earlier messages and keep one on the last block.